A program analyst has a folder on her agency laptop holding notes for a memo, a procurement document to review and an outline for a presentation. She doesn't write software, and she wonders whether any of this can be handed to an AI assistant.

Claude Cowork in Claude for Government Desktop is meant for this kind of work. It works directly with files on the desktop, which allows agency staff to delegate tasks to Claude. Anthropic names four examples: memo creation, RFP (request for proposals) reviews, casework and decks. Her memo, her review and her presentation each fall under one of those. Anthropic announced Claude Cowork in public beta in Claude for Government Desktop on July 7, 2026, together with Claude Code, which serves teams building and modernizing software systems.